**How do I avoid duplicate accounts when existing customers start using the Claude button?**

*We have years of password-based users, and none of them has a Claude identifier on file.*

Add an email check before account creation. With Sign in with Claude (a Beta Service), you first look up the ID token's `sub` claim, the user's identifier for your app. When that `sub` is new, see whether an account already has the same email address. This requires the `email` scope, so request `openid email`. If no account has the address, present your privacy policy and your own terms, then create the account, store the `sub` on it, and start your own session. If one does have it, the `email_verified` claim decides whether the user must first log in to that account.